**Good and poor fits for an evaluator-optimizer loop**

In an evaluator-optimizer workflow, a generator agent drafts an output, an evaluator agent critiques it, and the generator revises. Anthropic's March 5, 2026 article "Common workflow patterns for AI agents—and when to use them" separates the tasks that suit this loop from those that do not.

**Tasks worth considering it for.** Anthropic names code generation that has specific requirements (security standards, performance benchmarks, style guidelines), professional communications in which tone and precision matter, and any case where first drafts consistently miss requirements. It gives three examples:

| Task | Generator | Evaluator |
|---|---|---|
| API documentation | Writes the docs | Checks completeness, clarity and accuracy against the codebase |
| Customer communications | Drafts the email | Assesses tone and policy compliance |
| SQL queries | Writes the query | Checks for efficiency and security issues |

**Cases to avoid.** Anthropic advises against the loop in these situations:

- First-attempt quality already meets the need, so further iterations only burn tokens.
- The application is real-time and requires immediate responses.
- The task is simple and routine, like basic classification.
- The evaluation criteria are too subjective for an AI evaluator to apply consistently.
- Resource constraints outweigh the quality improvements.

Deterministic tools also displace the loop. Where they exist, as linters do for code style, Anthropic says to use them instead.

Both lists follow from Anthropic's general advice to begin with the simplest pattern that works and to match a pattern's complexity to actual requirements. An evaluator-optimizer loop should be implemented only if it improves output quality measurably, just as parallel processing should be added only when concurrent execution provides clear benefits.